**An output refusal with no link or moved directory behind it**

Suppose Claude Code refuses to handle a Bash command's output with `task output swap refused`, yet you find no symbolic link and no moved directory under its temp directory. An older release may be the cause: some versions occasionally showed this message when nothing of the kind existed. Check which version you are running. The versions that sometimes did this are those before v2.1.260, so moving to v2.1.260 or later is one way to address the error.